Two eligible end customers of the same company on Amazon Bedrock can be set up differently. For the first, the company serving Claude (the platform) keeps the S3 bucket and KMS key, so the data lands in the platform's bucket and the platform reviews Safety Cases. The second keeps its own bucket and key, so its data lands there and the review is its job. Storage and review always follow the holder of the bucket and key for eligible end customers under Enterprise Frontier Safeguards (EFS).